**Per-app access tiers for computer use in Claude Desktop**

Computer use in Claude Desktop assigns each app one of three access tiers. **View only** lets Claude see the app in screenshots, and it applies to browsers and trading platforms. **Click only** lets Claude click and scroll but not type or use keyboard shortcuts, and it applies to terminals and IDEs. **Full access** lets Claude click, type, drag, and use keyboard shortcuts, and it covers most other apps. The app's category fixes its tier, and the tier can't be changed.